**Which sessions to clean up after lifting a pause**

Ending unfinished turns covers more than the unpaused agent's own sessions. On a self-hosted Claude Managed Agents server, the administrator includes every session of the agent that is not yet ended and every session of an unpaused coordinator that uses it. Each one receives a single event with nothing alongside it, which closes open tool calls. Since the agent may then turn to an older message and call tools again, expect to resend it. That event is `user.interrupt`.